**Isn't accepting the terms enough to switch off Anthropic Human Review? Our admin accepted them and EFS still won't save.**

Accepting the terms covers only one of two conditions for Enterprise Frontier Safeguards (EFS), which is in beta.

1. **Approval from Anthropic.** An organization that lacks it has an Organization Admin accept the terms. Where no terms are offered, the route is to ask the Anthropic account team.
2. **A compatible policy.** Your organization's policy must not require Anthropic Human Review.

Your admin has dealt with the first condition, so look at the second. While a policy requires Anthropic Human Review, the **Enterprise Frontier Safeguards** card in the Claude Console might show **Ineligible**. The fix is to ask an admin to change that policy.